Grace is an operations engineer at a shipping firm with AWS credentials already exported in her terminal. She wants to remove an agent session on Amazon Bedrock by hand and had started writing her own request-signing helper.

Curl can do the signing. The example request for the Claude API's beta Delete Session (Amazon Bedrock) endpoint, `DELETE /anthropic/v1/sessions/{session_id}`, authenticates with AWS SigV4 request signing through two curl options and one header:

```bash
--aws-sigv4 "aws:amz:$AWS_REGION:bedrock" \
--user "$AWS_ACCESS_KEY_ID:$AWS_SECRET_ACCESS_KEY" \
-H "x-amz-security-token: $AWS_SESSION_TOKEN"
```

The `--aws-sigv4` value names the region and ends in `bedrock`. The `--user` option joins the access key ID and the secret access key with a colon. The `x-amz-security-token` header carries the AWS session token. Grace drops her helper and adds these lines to the call that permanently deletes the Managed Agents session.